**Can I fetch a plugin by name, like `GET /v1/organizations/plugins/release-helper`?**

No. The Claude Enterprise Plugins API expects the plugin's `id` in that path, and the `id` starts with `plugin_`. A value without the prefix, such as `release-helper`, returns `400`. A correctly prefixed ID that is not in your organization's inventory returns `404`.

Names are not reliable identifiers anyway. A `name` is unique only within its marketplace, so the same one can appear more than once across the organization. It is fixed for organization-owned plugins, but it changes when a member renames their own plugin in claude.ai. List the plugins to map names to IDs, here with the Python SDK:

```python
client = anthropic.Anthropic()

for plugin in client.organization.plugins.list(owner_type="organization", limit=20):
    print(f"{plugin.id}: {plugin.name}")
```